After the old beta headers are gone, some requests in a project coming from Claude Opus 4.1 or Claude Opus 4.5 have nothing beta about them anymore. Go through the call sites one at a time and ask whether the request to Claude Opus 5.6 still depends on a beta feature, such as a task budget with its `task-budgets-2026-03-13` header. For every request where the answer is no, send it with the SDK's standard Messages method.